Jorge explained his app's login design to Claude Code, then said only "get a helper to check security." The helper returned generic advice that ignored what he had described.

The helper was a teammate in a Claude Code agent team, the experimental feature enabled with `CLAUDE_CODE_EXPERIMENTAL_AGENT_TEAMS=1` in which a lead session spawns other sessions. Teammates load CLAUDE.md, MCP servers, and skills automatically, but the lead's conversation history never reaches them. Task details belong in the spawn prompt, the instructions a teammate starts with. Jorge's second attempt gives a path, focus areas, a relevant fact, and the output he expects:

```text
Spawn a security reviewer teammate with the prompt: "Review the authentication module
at src/auth/ for security vulnerabilities. Focus on token handling, session
management, and input validation. The app uses JWT tokens stored in
httpOnly cookies. Report any issues with severity ratings."
```